Anyone who wants to follow the experimental extension for intercepting, validating, and transforming context operations in the Model Context Protocol (MCP) can find it on GitHub. The work is experimental: the related proposal, SEP-1763, was a Draft when the Interceptors Working Group was chartered on 2026-04-21. The repository sits under the `modelcontextprotocol` organization, and its full name is `modelcontextprotocol/experimental-ext-interceptors`.